**The edit is gone but scores shifted**

Some repairs that preserve `thinking` blocks also alter how the application behaves. Take a change to a Claude API harness on a preserved-thinking model such as Claude Fable 5.2: its line disappears from the `prefix_diff.py` output, but quality scores differ afterward. The outcome is written down and the change is backed out, unless safety was the reason for making it. Catching this case is why behavior-affecting fixes are followed by a re-run of the quality eval, wherever a team has one.